**Not resending a conversation doesn't make it cheaper**

It seems natural that a Claude conversation which is no longer resent would cost less, but the model still has to read all of it. Message threads (beta) on Claude Platform work this way: while a thread lasts, resending stops and the first token arrives sooner, yet the bill is not reduced. Savings continue to come from prompt caching, so a developer using threads keeps sending `cache_control` with each request.